# Troubleshooting MCP Inspector CLI load tests

## The command exits `1` with `load_flag_conflict`

The MCP Inspector CLI reports invalid load-test flag combinations by exiting with status `1` and setting the envelope `code` to `load_flag_conflict`. Check these causes:

- **The method is wrong.** `--load` is rejected with any method other than `tools/call`.
- **An incompatible flag is present.** `--load` cannot be used with `--app-info`, `--output-format`, `--list-stored-auth` or `--print-handoff`. Remove the flag, or run it as a separate command.
- **A tuning flag appears without `--load`.** Every `--load-*` flag, such as `--load-rate`, requires `--load` itself.
- **Two `--load-*` flags clash.** Some pairs cannot be combined, and such a pair produces the same exit status and code.

A valid load test also needs a target. `--load`, which load-tests the tool instead of calling it once, requires `--method tools/call` and either `--tool-name <name>` or a scenario (a weighted mix of tools, resources and prompts).

## The run stopped starting calls after 10 seconds

With neither `--load-duration` nor `--load-requests` set, the duration defaults to `10` seconds. Pass a longer `--load-duration <sec>`, or a call count with `--load-requests <n>`.

## The run lasted longer than `--load-duration`

The duration controls only when new calls stop being started. Calls that are in flight at that moment still complete, so slow calls extend the run.

## Fewer calls ran than `--load-requests` asked for

Look for `--load-duration` in the same command. When both flags are set, the first limit reached ends the run, and the time limit may have arrived before the count.